Twelve project managers at an architecture firm each paste their own aging copy of a report template into a prompt. Elena, the product lead for the firm's project app, sees daily reports that differ in order, tone and headings.

A Skill on the Claude Platform lets her team standardize output across the entire feature. A Skill is a folder whose `SKILL.md` file holds a procedure; it is uploaded once and referenced by ID. Elena's developers write the report rules into one Skill and build a daily status report endpoint that attaches it through `container.skills` on a `messages.create` call to `claude-opus-5`, with the code execution tool enabled as the Claude API requires. Every project manager then gets the same structure, the same tone and the same sections in the same order, and nobody copies a template into a prompt.